**Q: I'm new to licensing. The notices in Anthropic's skills repo put imageio under a "2-Clause" license. What are the two clauses, and what do they let me do?**

The BSD 2-Clause License, as reproduced in `THIRD_PARTY_NOTICES.md` in the anthropics/skills repository, permits redistribution and use in source and binary forms, with or without modification, provided two conditions are met. First, redistributions of source code must retain the copyright notice, the list of conditions and the disclaimer. Second, redistributions in binary form must reproduce the same three items in the documentation and/or other materials provided with the distribution. The file applies this license to imageio 2.37.0 and imageio-ffmpeg 0.6.0.